**How to Add Material to an Open Investigation with the employment-legal Plugin**

This walkthrough covers "Add data" (Mode 2) of the internal-investigation skill in the employment-legal plugin, part of Anthropic's claude-for-legal GitHub repository.

**1. Start the mode.** Run the command below, say "add to the [matter] investigation," or paste documents or interview notes.

```
/employment-legal:investigation-add
```

**2. Name the matter.** When several investigation folders exist, the skill has Claude ask which matter the material belongs to. With only one folder, it proceeds.

**3. Say what the material is.** If context does not make it clear, expect a question about whether it is interview notes (and whose interview), a document batch, attorney notes or observations, or an Upjohn warning confirmation.

**4. Let every document receive a disposition.** Documents in a batch are tested against pull criteria, the skill's written tests for significance. A document marked `surfaced` met one or more of them and becomes a log entry. One marked `reviewed-nothing-significant` met none and gets only a one-line description in documents-reviewed.yaml.

**5. Read the batch report.** The skill prescribes this format:

```
Document review complete.
Reviewed: [N] documents
Surfaced: [N] as potentially significant
Logged as reviewed / nothing significant: [N]
New evidentiary gaps identified: [N]

Surfaced items:
[list with one-line description and which pull criterion triggered]
```

An evidentiary gap is a document or source that should exist but has not been found.

**6. Decide on the checklist.** Each matter has a sources checklist listing the interviews and records to gather. When new material corresponds to an item on it, Claude is told to ask whether that item should be marked complete or in-progress. It is not to mark the item complete on its own, because the attorney decides when a source is adequately covered.